Turning a Slack mention into a running agent session is split across separate files in the Slack × Claude Managed Agents quickstart, found in anthropics/claude-quickstarts. Signature verification, `url_verification` handling and the fire-and-forget kickoff live in `src/slack-events.ts`. The `sessions.create` call and the `user.message`, along with routing metadata, belong to `src/agent.ts`. The Bun server and the routes are in `src/main.ts`.